ChEMBL Connector for Claude: six tools, correct? Which ones?

Correct, there are six. The ChEMBL Connector, which gives Claude access to the ChEMBL Database of bioactive drug-like compounds, lists these tools in the Claude marketplace:

```
get_admet
get_bioactivity
compound_search
drug_search
get_mechanism
target_search
```

The names fall into two groups of three. Those ending in `_search` are `compound_search`, `drug_search` and `target_search`, while those beginning with `get_` are `get_admet`, `get_bioactivity` and `get_mechanism`. In the marketplace, the connector that carries all six appears under the name "ChEMBL".